**Decision guide: which route gets a connector to your team?**

Admins on Claude Team and Enterprise plans can provision connectors centrally with Enterprise-managed auth. The route depends on the connector and on how your organization signs in.

**Can the connector be provisioned?** These connectors can currently be provisioned through Enterprise-managed auth: Amplitude, Asana, Atlassian, Canva, Crossbeam, Datadog, Figma, Granola, Linear, Lovable, Monday.com, Notion, Slack, Supabase and Unblocked. Any MCP provider can add support.

**Do you run SSO with a supported identity provider?** If so, IdP-managed auth is open to you, and your identity provider controls who gets access. It is generally available and requires single sign-on (SSO) with a supported provider. Okta is supported, with more providers coming soon.

**No identity provider, or one that isn't supported?** Look at Claude-issued auth, which is in beta. Claude signs in current members of your organization, and no identity provider setup is involved. It works only where the connector's provider supports it. The beta includes Amplitude, Apollo.io, Atlassian, Datadog, Dropbox, Figma, Granola, HubSpot, Linear, Mixpanel, Notion, PagerDuty, Semrush and Supabase.

The two lists differ, so check the name you care about. Notion and Linear appear on both. Slack, Asana and Canva can be provisioned through Enterprise-managed auth but are not in the Claude-issued beta.

**Is the service just for one person?** Central provisioning covers the connectors you enable for the organization. Members can still add personal connectors on top of those and connect additional services for their own use.